The letters RLHF stand for reinforcement learning from human feedback, a technique that was used in training Claude. Its starting point is a pretrained language model, and its aim is behavior consistent with human preferences. The human feedback consists of ranking a set of two or more example texts. Reinforcement learning then encourages the model to prefer outputs similar to the examples that were ranked higher.